**Q: I thought Claude's effort levels were just low, medium and high. How do I see which ones a given model offers?**

Look the model up with the Get a Model endpoint of the Claude Models API, `GET /v1/models/{model_id}`, and read `capabilities.effort`. The example response, for `claude-opus-5-5`, lists five levels, not three: `low`, `medium`, `high`, `xhigh` and `max`. Each level has a separate `supported` flag, and the `effort` object also has an overall `supported` flag:

```json
"effort": {
  "high": { "supported": true },
  "low": { "supported": true },
  "max": { "supported": true },
  "medium": { "supported": true },
  "supported": true,
  "xhigh": { "supported": true }
}
```

A check for one level reads a path like `capabilities.effort.xhigh.supported`.